`GET /v1/organizations/analytics/user_cost_report`, the legacy Claude Enterprise per-user cost report, offers array filters of up to 100 items each. `user_ids[]` takes tagged user IDs. `models[]` and `products[]` default to all models and all products. `speeds[]` accepts `fast` or `standard`, and `context_windows[]` accepts the pricing tiers `0-200k` or `200k-1M`. `inference_geos[]` accepts `global`, `us` or `not_available`, the last matching rows where the region is unset. `slack_channel_ids[]` limits results to usage from particular Slack channels.

```http
GET /v1/organizations/analytics/user_cost_report?starting_at=2026-03-01T00:00:00Z&speeds[]=fast&context_windows[]=200k-1M
```